**Self-test: receiving and reading Claude Managed Agents session events**

**1. Name the three mechanisms for receiving events.**
They are streaming over Server-Sent Events at `GET /v1/sessions/{id}/events/stream`, polling the paginated list at `GET /v1/sessions/{id}/events`, and webhooks, which Anthropic POSTs to your HTTPS endpoint.

**2. A developer expects a webhook body to contain the agent's reply. Why is that wrong?**
Webhooks announce session state transitions, and their payloads are thin: they contain IDs only. They are HMAC-signed, and they are registered in the Console.

**3. Which fields appear on every persisted event?**
Each one has `id`, `type` and `processed_at`. The last is in ISO 8601 format and is set when the event finishes processing.

**4. You send a `user.message` while earlier events are still pending, and its `processed_at` reads `null`. Did the send fail?**
No. On events that you send, `null` means that the event is still queued behind earlier ones.

**5. You send a `user.custom_tool_result`, and the echo already has a timestamp. Is that consistent with question 4?**
Yes, because three types are processed on receipt: `user.custom_tool_result`, `user.tool_result` and `user.define_outcome`. They come back with `processed_at` populated.

**6. Would a `user.interrupt` get the same treatment?**
It is not among those three exceptions, so the general rule for sent events applies.

**7. What identifies an `event_start` or `event_delta`?**
These are preview events that appear only on the stream. They carry only the `id` of the event being previewed.